Rosa is writing a Rust function that Claude should be able to call with a latitude and a longitude. Her first plan is to dig those values out of the incoming request herself with a helper she would reuse in every function.

The Rust SDK for the Model Context Protocol (MCP), the `rmcp` crate, already supplies that piece. In MCP, a tool is a function the model can call with user approval, and the client sends the tool its arguments. `Parameters` unwraps those arguments. It lives in `rmcp::handler::server::wrapper`:

```rust
use rmcp::handler::server::wrapper::Parameters;
```

The MCP weather tutorial imports it from `rmcp` 3.4, with the features `server`, `macros` and `transport-io` enabled, on Rust 1.88 or higher. `Parameters` deals with what goes into a tool. What comes out is described separately by `schema_for_output`, which builds the JSON Schema a tool advertises for its results.